**Q: What happens to texts from people I haven't approved? Options?**

In the Claude Code iMessage plugin, the `dmPolicy` setting governs texts from senders other than you who are not on the allowlist. It takes three values:

- `allowlist`, the default, drops such texts silently. The plugin's ACCESS.md calls it the "Safe default for a personal account."
- `pairing` replies to the sender with a pairing code and drops the message.
- `disabled` drops everything except self-chat (texting yourself), which always bypasses the access gate.

You change the policy with `/imessage:access policy <value>`, for example:

```
/imessage:access policy pairing
```